**Our production deploy job calls the Claude API from GitHub Actions. Can a human sign-off stand between that job and its Anthropic token?**

Pin the federation rule to a deployment environment and put the reviewers on that environment. Under Workload Identity Federation, the rule determines which workflow runs may exchange GitHub's identity token for an Anthropic access token. Environment-gated deployments carry a `sub` claim shaped like `repo:<owner>/<repo>:environment:<name>`, so for a deploy job use this in the rule's `match` block:

```json
"subject_prefix": "repo:your-org/your-repo:environment:production"
```

The second half is configured in GitHub, not in the Claude Console: gate the `production` environment with required reviewers. Branch pushes and pull-request runs have `sub` values ending in `ref:...` or `pull_request`, which this prefix doesn't match.